**Q: Steps to enable web search and fetch on self-hosted Claude Managed Agents?**

Begin by checking that your inference provider supports the web tools you need, `web_search`, `web_fetch` or both. If a model gateway is in use, have its owner confirm that it forwards both tool definitions unchanged to a provider that runs them. Next, add this to the server's YAML settings file:

```yaml
web_tools:
  enabled: true
```

Here `enabled` is nested under `web_tools`, which gives the setting `web_tools.enabled: true`. Finally, apply the change. From that point, each agent's own web search and web fetch restrictions decide what it can read, as they do on the hosted service.